**Non-promptable offering, EFS, Claude Platform: who must be eligible?**

Only some of your customers. A non-promptable offering reliably limits the instructions to Claude, the output, or both, so your product determines what Claude can be used for. When you offer Enterprise Frontier Safeguards (EFS) on Claude Platform through such an offering, you can serve all of its end customers, meaning all of your own customers who use it.

Eligibility is required only of end customers who store their own safety data and review their own Safety Cases.

Keep the platform in mind. This answer is for EFS on Claude Platform. EFS on a cloud platform, which includes Claude Platform on AWS, is treated separately, and there you start with the requirements for each kind of offering.